**Incident Review: Why One Chat Turn Produced Two Claude API Requests**

*What was observed.* A C# service built on the Claude API SDK logged two outgoing requests for every question a user asked.

*Cause.* The handler looped over a stream to print text and then asked the same stream for the finished message:

```csharp
var stream = client.Messages.CreateStreaming(parameters);
await foreach (RawMessageStreamEvent streamEvent in stream)
{
    // print text
}
Message message = await stream.Aggregate();
```

In the C# SDK, each pass over a stream sends a new request. The `await foreach` was one pass and `.Aggregate()` was another.

*Why the second call was there.* The service needed the stop reason and usage. The SDK builds these into the final `Message`, along with the content and tool inputs, so the team was right not to reconstruct them from deltas (the incremental pieces that arrive as events). The error was in fetching the message with a second pass.

*Fix.* A stream should use one of two routes. `.Aggregate()` suits code that wants only the finished message, and `.CollectAsync(aggregator)` suits code that also handles events. This handler displays text, so it took the second route:

```csharp
var aggregator = new MessageContentAggregator();
await foreach (RawMessageStreamEvent streamEvent in client.Messages.CreateStreaming(parameters).CollectAsync(aggregator))
{
    if (streamEvent.TryPickContentBlockDelta(out var delta) &&
        delta.Delta.TryPickText(out var text))
    {
        Console.Write(text.Text);
    }
}
Message message = aggregator.Message();
```

The `MessageContentAggregator` gathers events during the pass that prints them, and `aggregator.Message()` returns the result after the loop ends. One request now supplies both the live text and the complete message.